**Staged startup after restoring a self-hosted Claude Managed Agents database**

The staged startup preserves agent pauses after a restore on a self-hosted Claude Managed Agents server. It runs in this order:

1. Start only the servers.
2. Pause the agents again.
3. Copy the `/workspace` files that sandboxes would otherwise remove.
4. Set workspace retention to `0`.
5. Start workers and sandboxes.
6. Start the applications that call the server.

The last step waits for a test: start a session with an agent that isn't paused, and continue only if it can run a command.